A team running an online tutoring service has a wish list for its Claude calls. They want a log line for each call, their own rules for trying again, extra notes attached to outgoing requests, and a second model to ask when Claude declines a request. Each item currently lives in a helper function that developers must remember to use.

None of these jobs belongs to one lesson feature; they cut across the whole codebase. Middleware in the Anthropic SDK is meant for such cross-cutting concerns: logging, custom retries, request annotation, and a fallback model for declined requests. Middleware is code that the SDK runs before its HTTP client sends a request and after the response arrives.

The team can write each concern as its own middleware and pass them all when creating the client. In the Python SDK, the form is `middleware=[first, second]`, as an argument to `Anthropic(...)`.